**What goes in the curly braces in `/v1/organizations/rbac_groups/{...}`? The group's name, like "Engineering"?**

Use the ID rather than the name. The Get RBAC Group endpoint of the Claude API has one path parameter, `rbac_group_id`, and it is a string that holds the ID of the RBAC Group you want to retrieve. The full route is `GET /v1/organizations/rbac_groups/{rbac_group_id}`.

In Anthropic's example response, the group named "Engineering" has the ID `rbac_group_012rppKaSVsmTo6NqRDXQXNF`, so a request for it would go to:

```
GET /v1/organizations/rbac_groups/rbac_group_012rppKaSVsmTo6NqRDXQXNF
```

Only Claude Enterprise organizations have access to the RBAC Groups API, including this endpoint.